Trust and security were the grounds on which Anthropic was "clearly ahead of the competition," in the judgment of Ed Chu, CTO of BlueFlame AI. Chu noted that financial institutions "have very low risk tolerance." Meeting those institutions' stringent requirements was the specific reason BlueFlame, a company that gives small investment teams enterprise-grade analysis, chose Claude, as recorded in Anthropic's customer case study.